Treat each summary as worth one trigger threshold of tokens, and cumulative usage can be approximated by multiplication. With the threshold at 100,000 tokens, twelve summaries suggest about 1,200,000 tokens used, still under a 3,000,000-token budget. The figure is only an estimate, not an exact count. This arithmetic is the budget check that a Python client runs alongside threshold compaction (Claude Messages API, beta `compact-2026-01-12`), using its own variables:

```python
TRIGGER_THRESHOLD = 100_000
TOTAL_TOKEN_BUDGET = 3_000_000
n_compactions = 12

print(n_compactions * TRIGGER_THRESHOLD >= TOTAL_TOKEN_BUDGET)  # False
```